Some outputs have to be consistent yet do not fit inside a schema. When a schema leaves too little room, a developer building on the Claude API should set aside structured outputs, which is Anthropic's recommended feature for schema-following JSON, and shape the response through the prompt. The tools for that job are the consistency prompting techniques, such as a precise format specification in JSON, XML or a custom template, or examples of the wanted output.